**`apiKey` across the Anthropic TypeScript packages in v1**

`apiKey` means a different header depending on the package. In `@anthropic-ai/sdk` v1, which uses Claude API version `2026-10-21`, the option and the `ANTHROPIC_API_KEY` variable are sent in `Authorization`, as `authToken` already was. `@anthropic-ai/aws-sdk` does likewise with `apiKey` and `ANTHROPIC_AWS_API_KEY`. In `@anthropic-ai/foundry-sdk`, `apiKey` remains `X-Api-Key`, and in `@anthropic-ai/bedrock-sdk` it was a bearer token before the upgrade.